Good candidates for a Claude API message thread, which lets calls after the first send only their new messages, meet three conditions at once. Many calls extend a single append-only history. Every gap between calls, counting tool time and the user's pauses, is shorter than a thread lasts. And there is something heavy to leave out of the upload: a long accumulated prompt, large payloads or a slow uplink. The fit depends on all three holding together.